**The output was an SVG, and the reviewer saw only a number**

A Claude-powered app generates SVG files, and its owner is asked to approve an eval's scores. Unless those files can be opened, the approval has nothing to rest on, so access must come before the request. The same holds for generated HTML and plots, input PDFs and images, and any file the model wrote. Under `/claude-api build-eval`, a lite report is handed over with the file paths listed separately. The full viewer of `report.html` shows the files in its Transcripts tab after they are placed in the `attachments` slots.